**Q: Plaid asked me to consent to sharing investment and loan data, so Claude can see my stock positions and my mortgage rate now, right?**

No. Plaid, the network that Claude's Personal Finance uses to connect to banks, may show its own screens asking for consent to share investment, credit, and loan data, but those screens cover more than Claude reads today. For investments, loans, and cards, Claude reads balances and credit limits. It doesn't read holdings, trades, rates, or terms. That means Claude can see an investment account's balance without seeing which stocks are in it, and a loan's balance without its interest rate. Personal Finance is in beta on Pro, Max, and Ultra plans in the US only.